**A system account picker instead of a browser window**

A user of Claude Desktop on 3P on Windows or macOS may see the operating system's account picker appear at sign-in, with nothing opening in a web browser. After the user chooses or signs in to a work account, a token is issued, and the password never passes through the app. This experience means that the Microsoft Entra ID sign-in is running through the OS identity broker, which is the component that issues the token.